**Skills work without extra configuration**

A Claude Agent SDK session can use discovered skills even if the code never mentions them. As in the Claude Code CLI, skills found on disk are switched on by default and Claude has the Skill tool for invoking them. That is the behavior you get when the `skills` option is omitted from `query()`; passing `"all"`, a list of names, or `[]` sets the scope explicitly.